Tomás, a freelancer on the Max plan, has just moved to a new MacBook. His recipe app's code sits in a local folder, and he wants Claude to build and try it from a project, where Claude works in the cloud by default.

He needs to set up Remote Control, the feature that lets Claude work on his Mac. Both steps are in **Settings > Code** in Claude Desktop (v19.28495.0 or later):

1. Set the Remote Control dropdown to **Continue and start new sessions** or **Only start new sessions**. Either choice works.
2. Add the app's folder to the **Folders** list, which lets Claude edit files and run commands in it.

Claude can then test the app in Claude Code Desktop's iOS Simulator pane, a public beta on macOS. Colleagues on Team or Enterprise plans also need Remote Control turned on for their organization.